`created_at.gte`, `created_at.gt`, `created_at.lte`, and `created_at.lt` are dotted sub-parameters that restrict the Activity Feed of Anthropic's Compliance API to a time window on the `created_at` field. Time is one of four filter dimensions. The feed can also be narrowed by organization, by actor, and by activity type, and it produces hundreds of distinct activity types to choose from.